Elena maintains a cooking assistant built on Claude. She has forty test questions with Claude's replies pasted beside them, and her notes in the margin say things like "fine," "meh," and "pretty good." She can't add those notes up or compare them with next month's results.

Step 4 of the prompt evaluation workflow, from the Claude Academy course on Claude with Amazon Bedrock, replaces those notes with numbers. Each question-answer pair is fed into a grader, the component that evaluates the quality of Claude's response and assigns a score, typically on a scale of 1 to 10.

Elena passes the grader both parts of each pair, the question and the reply it received, and repeats this for all forty. In the course's three-question example, the pairs scored 10, 4 and 9. Averaging such scores gives one overall performance metric for the prompt version being tested.